**After diffing my captured chats, do I have to collect a second batch to replay against the Claude API?**

One batch covers both jobs. In a preserved-thinking migration (finding the history edits that invalidate earlier `thinking` blocks on models like Claude Fable 5.2), ten to thirty normal conversations are enough. You first compare their consecutive request bodies with `prefix_diff.py`, and later the same conversations serve as the test slice that you replay to get the API's own diagnosis.

For the replay, note that `drop_block_probe.py` is first-party only. It cannot replay captures taken on Amazon Bedrock or Google Cloud Vertex AI; on those platforms, run your own client and read `input_transformations` from its responses.